The cryptography toolkit on a car-wash subscription app's aging server handles elliptic-curve signatures and nothing newer. Its maintainer sees a second key type in the list that Anthropic returns and wonders whether the log checker must stop there.

It can continue. A verifier of the Access Transparency transparency log (beta, Compliance API) skips any `log_keys` entry whose `algorithm` it does not support, and does so before parsing that entry's `verifier_key`. The two named algorithms sign a checkpoint's note body, the bytes before the blank line, differently:

- `ecdsa_p256_sha256`: an ECDSA P-256 signature in ASN.1 DER over the SHA-256 of the note body.
- `ml_dsa_65`: an ML-DSA-65 signature (FIPS 204) over the note body, with an empty context string.

This server verifies the ECDSA signature and passes over the `ml_dsa_65` key. A verifier that does support ML-DSA-65 should require that signature too, accepting a checkpoint without it before February 12, 2027.